**Zero folders or no limit at all**

Arjun supports a lab with both Mac and Windows machines. His report on which folders staff may open in Claude turns missing counts into zero, so it claims that Mac users are locked out when they are unrestricted.

In the Compliance API activity feed (`GET /v1/compliance/activities`), a `claude_desktop_allowed_folders_changed` update describes the Claude Desktop lists for "Allow only the folders on the list". Its `current_value` is always set and covers one list for Mac and Linux and another for Windows:

```json
{
  "mac_and_linux_all_folders": true,
  "mac_and_linux_folder_count": null,
  "windows_all_folders": false,
  "windows_folder_count": 0
}
```

Each `_all_folders` field is always set. True means "All folders" is chosen and that list limits nothing; false means the list applies. A count of 0 means "No folders", and a count is null or absent exactly when the matching `_all_folders` is true. Here Mac and Linux are unlimited and Windows allows none.